Oluwaseun operates a customer-support agent that handles very long threads. He sees that a context was summarized and closed, and he wants to know how big it must have been at that moment.

In the Claude beta Messages API, that event shows up as a `compaction` entry in `usage.iterations`. When an input-token trigger is in effect, each `compaction` entry closes a context that had reached at least the trigger's threshold. The input-token trigger is the default, and its threshold is 150,000 tokens unless configured otherwise.

Since Oluwaseun left the default in place, the closed context held at least 150,000 tokens. He treats that number as a floor, because the context can exceed the threshold by the final iteration's output and tool results. The entry's own token counts don't give the closed size, since they cover only the summarizing request.